`attribution.sessionUrl` is the Claude Code setting that controls the `Claude-Session: <url>` commit trailer instruction on a self-hosted runner. Claude Code instructs Claude to end its commit messages with that trailer whether or not the runner was started with `--configure-git`. Set `attribution.sessionUrl` to `false` in the runner host's `~/.claude/settings.json`, then restart the runner, and the instruction is turned off. Self-hosted environments, which run cloud sessions on your own runners, are in public beta on Team and Enterprise plans.